Two lists are worth making before you put tunnel hostnames into OAuth metadata for a Claude Enterprise MCP tunnel. One names the other applications that validate `issuer`, because that value changes to the route's tunnel hostname. The other names the clients inside your network that sign in by reading the authorization server's or MCP server's document, for example Claude Code on a member's computer. They would receive hostnames that accept connections only from Claude and would lose sign-in. Any entry on the second list rules out split metadata in favor of **Tunnel OAuth configuration**.